**An action that deletes a Slack channel's Claude sessions and memory**

Picture a cleanup job that uses the beta Claude Tag API, available to Claude Enterprise organizations, to tidy up the Slack channels of finished projects. If the job targets the wrong channel, that channel's sessions and memory are deleted, and the step cannot be reversed. The operation with this effect is removing a channel from Claude Tag, Claude's Slack teammate feature, so the list of target channels deserves a check before the job runs.